Before reviewing a pull request, Ingrid, a platform engineer at a travel agency, wants the complete list of settings for the tool her team's agent uses to retrieve web pages.

The agent is declared with `anthropic_beta_agent` in the Anthropic Terraform provider, and the tool is configured at `tools.agent_toolset_20260401.configs.web_fetch`. That entry accepts six attributes, all optional. `allowed_domains` and `blocked_domains` are hostname lists that limit which hosts are fetched, and they cannot be combined. `enabled` makes the tool available to Claude or not, overriding `default_config`. `max_content_tokens` caps the tokens of fetched text put in context per call. `permission_policy` controls whether calls are auto-approved or require confirmation. `url_sources` sets which sources contribute fetchable URLs.

```terraform
configs = [{
  web_fetch = {
    enabled           = true
    allowed_domains   = ["docs.example.com"]
    permission_policy = { always_allow = {} }
  }
}]
```